**Q: My understanding is that a remote session transcript from the Claude Compliance API has everything in it, thinking and images too. Correct?**

No, thinking blocks and images are not included. A remote session is a Cowork session that runs in an Anthropic-managed cloud environment, and this endpoint retrieves the transcript of one such session:

```http
GET /v1/compliance/apps/sessions/remote/{claude_remote_session_id}/messages
```

The transcript contains user prompts, assistant responses, and tool calls along with their results. One more kind of content is held back. Claude's apps add some notes for the assistant to a user's message without showing them to the user, and some of those notes are withheld: the `text` block comes back empty with `added_as_context: true`.